Showing how a Zoho Books cash balance changed since last week requires a figure stored from the previous pulse report, since no history endpoint exists; without that figure the week-over-week delta is left out. This rule belongs to the business-pulse skill in Anthropic's Small Business plugin. The current total is the sum of `current_balance` over bank and cash accounts, with `bcy_balance` giving the base-currency equivalent, and those fields come from `list_bank_accounts` called with `filter_by=Status.Active`.